Platform coverage for client-side fallback, the Claude SDK middleware that retries refusals on a listed backup model, spans seven entries, and the status is beta on each one:

- Claude API
- Amazon Bedrock
- Amazon Bedrock (bedrock-runtime)
- Claude Platform on AWS
- Claude Models on Google Cloud (Anthropic managed)
- Claude Models on Google Cloud (Google managed)
- Microsoft Foundry

On all of them, the middleware handles the SDK's beta Messages methods.